A marketing manager at a furniture retailer asks her IT team why she cannot work on pitch decks in Claude Desktop. The company runs Claude Desktop on 3P, the third-party deployment that administrators control through managed-configuration keys.

The key her administrator needs is `artifactsEnabled`, a boolean shown in the app as "Allow Artifacts" and available since version 4.16336.0. Turning it on lets users open and change designs and slide decks. It does not let anyone start a new one. For that, the administrator also turns on Design (`artifactsDesignEnabled`), Slides (`artifactsSlidesEnabled`), or both. Since the marketing team wants fresh decks and fresh designs, all three keys go on:

```json
{
  "artifactsEnabled": true,
  "artifactsDesignEnabled": true,
  "artifactsSlidesEnabled": true
}
```